**Asking Claude Code something without adding to the conversation**

Partway through a task in Claude Code, a person may want a quick answer about the session that should not become part of the conversation history. An ordinary message would be added to that history. The command built for this case is `/btw`: type it at the start of the message, follow it with the question, and Claude Code treats it as a side question kept out of the conversation.